**Q: What's the long-term goal for Shortcut? How many people do its makers think it could reach?**

Nico Christie, co-founder of Fundamental Research Labs and the person who leads its AI spreadsheet tool Shortcut, framed the goal around the number of people who use spreadsheets. In Anthropic's case study of the company, Christie said, "Excel is used by a billion or so people, spreadsheets by two billion." The stated aim follows from those estimates: "Shortcut's mission is to give the feeling we get when using Claude to a billion spreadsheet users around the world." Both usage figures are Christie's own, as quoted in the case study.